**What sets a subagent's permission mode in Claude Code**

The subagent inheritance rules determine the permission mode under which a subagent runs in Claude Code. A value placed in the tool call that launches the subagent cannot override them, so a call asking for `"dontAsk"` or `"auto"` that way is simply disregarded. A team name passed in the same call is disregarded too. Developers reading tool inputs in the Python Agent SDK will find these two deprecated fields as `mode` and `team_name` on the `Agent` tool.